**Why sorting or merging is missing from a Claude Docs table menu**

A table with just one row under its header offers no sorting in Claude Docs, and neither does a table containing cells merged across rows. With two or more rows beneath the header and no such merges, put the cursor in the column to order by, press Shift+F10 (Fn+Shift+F10 on a Mac laptop), and choose "Sort column ascending" or "Sort column descending." Combining cells has its own requirement: select several cells first, and the same menu then lists "Merge cells."